**Checking that an MCP webhook POST is authentic**

To confirm that a delivered event was signed with the subscription's secret, an endpoint rebuilds the signed string. It joins the `webhook-id` value, a period, the `webhook-timestamp` value and another period, appends the body, computes HMAC-SHA256 with the secret and encodes the result in base64. That result should match what follows `v1,` in the `webhook-signature` header. The format comes from Standard Webhooks, the scheme adopted by the Model Context Protocol Events Extension in SEP-3415 of 2026-10-05.

```
webhook-id: msg_2KWPBgLlAfxdpx2AI54pPJ85f4W
webhook-timestamp: 1739980800
webhook-signature: v1,<base64 HMAC-SHA256(secret, "msg_2KWPBgLlAfxdpx2AI54pPJ85f4W.1739980800." + body)>
```